**Settings read at launch or fetched from your own server**

Some organizations put every setting into a mobile device management (MDM) profile or registry policy, some rely on the local configuration file, and some push a profile holding the bootstrap keys so that the app fetches its settings from a bootstrap server, which the device points to. Claude Desktop on third-party (3P) groups all of these under one name: configuration on the device. Settings stored on the machine are read when the app launches, and server-held settings are fetched. The alternative is the Enterprise Admin Console.